A business development rep asked Claude about an engineering director her team had never tracked. Claude found him outside the workspace and asked whether to keep him. She says yes and is curious what happens next.

The contact-research skill in the Common Room plugin (anthropics/knowledge-work-plugins) defines the step. The director came from Prospector, which the skill searches for people not in Common Room, and reading Prospector adds nothing to the workspace. A separate write is needed. Once the user agrees to the question "Want me to save [Name] as a contact in Common Room?", the skill tells Claude to create the contact with the `commonroom_create_object` tool, passing `prospectorContactId`.

The skill's saving rules apply too. Claude is told to show the fields and values, to ask before every write, and to report what was saved and anything rejected, with the reason.